# Questions and answers: limits of `anthropic_beta_external_storage`

The `anthropic_beta_external_storage` resource belongs to the Anthropic Terraform provider (public beta). It manages External Storage, a bucket in your organization's cloud account that holds inference data Anthropic writes from attached workspaces.

**Can a multi-region Google Cloud bucket be used?**
No. Neither multi-regions nor dual-regions are supported. `provider_config.gcp.region` has to be a single region from the list in the setup guide, and `us-east5` is an example of the value.

**Is `team-google-data` an acceptable bucket name?**
It is not, because `provider_config.gcp.bucket_name` can't contain `google`, nor begin with `goog`. The name also omits `gs://`, runs from 3 to 63 characters, uses only lower-case letters, digits and hyphens, and has a letter or digit as its first and last character.

**Should an alert be built on `healthy`?**
No. This read-only boolean, found under `status.active`, `status.available` and `status.draining`, records whether the latest recorded check of the bucket passed. A bucket can stop working while the value stays `true`, so it shouldn't be used for monitoring.

**What does it mean when `status.draining.removal_started` is true?**
A delete has started removing the storage, and there is no way to reverse that. Attaching the storage is no longer possible. Issuing another delete finishes the removal.

**Must storage that already exists be created again to be managed in Terraform?**
No, it can be imported by its ID with the `terraform import` command, although Terraform doesn't activate storage that it imports:

```shell
terraform import anthropic_beta_external_storage.example_beta_external_storage '<external_storage_id>'
```